Rewriting a draft extensively, restating it in other words, putting it into another language, or blending it with other prose can all leave AI-written text without a mark that detection can find. This applies to text from supported Claude models, whose embedded watermark is part of the text itself. Light changes may leave that watermark in place, while these four heavier kinds of change may not, so reworked text that shows no Claude watermark could still have started as Claude output.